Sometimes a person wants a completed piece of work back from Claude rather than a conversation about that work. Anthropic's offering for this purpose takes a description of what is needed, along with the source material the user points it to, and hands back a finished output. Its name is Cowork, and Anthropic presents it as a form of Claude to which work can be handed off, beyond chatting.